An IDE's auto-import picked the wrong `Message` class in a shipping-notification service, which already uses a mail library with a class of that name. The developer, adding streamed Claude replies, now wants to write the imports out by hand and needs the exact locations.

Four classes of the Anthropic Java SDK's streaming pattern are spread across three packages:

```java
import com.anthropic.core.http.StreamResponse;
import com.anthropic.helpers.MessageAccumulator;
import com.anthropic.models.messages.Message;
import com.anthropic.models.messages.RawMessageStreamEvent;
```

`StreamResponse`, the object returned by `client.messages().createStreaming(params)`, lives in `com.anthropic.core.http`. `MessageAccumulator`, which builds the final message from the events, is in `com.anthropic.helpers`. The remaining two share `com.anthropic.models.messages`: `RawMessageStreamEvent` is the type of each event in the stream, and `Message` is what `accumulator.message()` returns once the stream has been read to its end. That last class is the `Message` the notification service's streaming code needs.